**Why an async Java callback ran on an unexpected thread**

A callback on an async Claude API call in the Anthropic Java SDK may run somewhere other than the client's completion executor, the executor that starts async requests and handles their responses. If it executed on your own thread, you may have attached it to a future that was already complete. Attaching it with `thenApplyAsync` or another `Async`-suffixed method bypasses the completion executor too. Code that handles an async stream has a separate home, the `streamHandlerExecutor`.